**Can a Claude Team plan have a SCIM email mismatch?**

An admin on a Claude Team plan who is troubleshooting a Microsoft Entra ID login can rule out one explanation. Team plans don't have SCIM provisioning, so there is no SCIM-supplied email that could disagree with the one sent at single sign-on (SSO). Admins of an Enterprise plan or a Console organization that provisions people through SCIM should keep the possibility open, because those are the organizations where the Entra ID SSO/SCIM email mismatch can block access.